**Review notes: a science journalist's research plan using Claude's bioRxiv connector**

The plan under review has two steps. The journalist asks Claude, through the bioRxiv connector, for recent cancer immunotherapy preprints on bioRxiv, then writes up the most striking result as "a published study".

*Note 1: The discovery step is sound.* The connector's search_preprints tool finds preprints by date range, subject category or recent submissions, and gives the DOI, title, authors, abstract and category for each result. To narrow the search to a discipline such as immunology, get_categories lists all 27 bioRxiv subject categories.

*Note 2: The phrase "a published study" is unsupported at this stage.* Preprints on bioRxiv and medRxiv are screened only for plagiarism and non-scientific content, and they are NOT peer-reviewed. A DOI makes a preprint citable, but it is no sign of peer review.

*Note 3: Add a verification step.* Science journalists are among the connector's intended users, and verifying preprint status before reporting is one of their uses for it. The get_preprint tool reports whether a specific preprint has been published in a peer-reviewed journal. The same call retrieves the full abstract, funding details, license information, the PDF URL and the corresponding author's contact information, which the journalist can use to request comment.

*Note 4: Allow for revisions.* Version control tracks changes to a preprint over time, so the text read today may later be revised.

The revised plan is to search, retrieve the chosen preprint's metadata, and describe it as a preprint unless a journal publication is confirmed.